**Which of three files did that come from?**

Ingrid coordinates a community theater and sends Claude three PDFs at once: the script, the rehearsal schedule and the venue guide. Her Python app runs on Claude through Google Cloud's Vertex AI. When an answer says the stage door opens at six, she can't tell which file said so.

Claude's citations feature answers that with two fields. After she adds a `title` and `"citations": { "enabled": True }` to each document block, every citation Claude returns includes `document_index`, which identifies which document was cited when multiple documents were provided, and `document_title`, the title she assigned to that document. If she titles the venue guide `"venue-guide.pdf"`, a citation drawn from it carries that string in `document_title`. Her app can show the title to the cast and use `document_index` to tell the three documents apart in code.